Claude 4-series support in the MCP connector, the beta feature that connects the Messages API to remote Model Context Protocol (MCP) servers, consists of six models. Four are Opus models: `claude-opus-4-8`, `claude-opus-4-7`, `claude-opus-4-6` and `claude-opus-4-5-20251101`. One is a Sonnet model, `claude-sonnet-4-6`, and one is a Haiku model, `claude-haiku-4-5-20251001`. These are supported alongside Claude 5-series models.